The Default Workspace shouldn't carry either group of traffic when you split your customers ("end customers") by eligibility for zero data retention (ZDR). On the Claude API, it's open to every user whose organization role allows API access. An organization admin instead creates one workspace for eligible end customers and another for those who aren't eligible. This setup applies to the Claude API, Claude Platform on AWS, and Claude Models on Google Cloud (Anthropic managed).